**C# newbie using Anthropic's tool runner. After I trigger compaction, do I swap the message list myself?**

The runner does that part. Call `CompactBeforeNextTurn()` on it; when the current turn and its tool calls have finished, it sends the on-demand compaction request (which asks Claude for a summary) and replaces its history with the message that comes back.

One step stays with you. On-demand compaction is in beta, and the runner won't add the `compact-2026-09-04` beta by itself, so include it when you create the runner.

Method names by SDK language: `CompactBeforeNextTurn()` in C# and Go, `compact_before_next_turn()` in Python, `compact_before_next_turn` in Ruby, and `compactBeforeNextTurn()` in TypeScript, Java and PHP.